**My team keeps everything in a Zite workspace. I assumed the Zite plugin for Claude only lets you look things up. Is that right?**

No, it goes beyond lookups. According to its Claude marketplace listing, the Zite plugin helps users do four things with their private Zite workspace data through Claude: inspect it, query it, analyze it and update it. Updating is named alongside the read-oriented actions, so changing data is part of what the plugin is described as doing. The listing also names what the data includes: databases, tables, fields, records and aggregations. The tool names support the description, since they include both readers like `get_record` and writers like `update_record`.